One config file serves both deployments of a translation-memory tool: Microsoft Foundry (hosted on Anthropic) and Microsoft Foundry (hosted on Azure). The developer picked Claude Opus 5.6 because the tool should weigh each glossary lookup before it makes the next, and assumes that both hostings offer the same choices.

They differ. Interleaved thinking, the thinking that happens between tool calls, covers fewer models on the Azure-hosted variant. Listed only for the Anthropic-hosted one are the Claude Fable models (5.2, 5.1, 5), the Claude Mythos models (5.2, 5.1, 5), Claude Opus 5.6, Claude Opus 4.7, Claude Opus 4.6, Claude Sonnet 4.6 and Claude Opus 4.5. Claude Opus 4.5 is in beta there and needs the deprecated extended thinking plus the beta.

A shared config should name a model with interleaved thinking available through the Messages API on both hostings, such as Claude Opus 5.5 or Claude Sonnet 5.6.